A textile mill owns the bucket and encryption key for its conversations with a fabric-sourcing assistant, which runs Claude on Amazon Bedrock. The mill's cloud administrator asks why the vendor needs any permissions at all on storage it doesn't hold.

The vendor needs them for one purpose. In Enterprise Frontier Safeguards (EFS), which keeps retained prompts and responses in storage the customer controls, the platform saves the bucket on the end customer's Bedrock project. When the end customer holds the S3 bucket and KMS key, they grant the platform's AWS role this access so it can do that:

* `s3:GetObject` and `s3:PutObject`, limited to `amazon-bedrock-retention-storage-validation/*`
* `kms:GenerateDataKey` and `kms:Decrypt` on the key

The S3 grant covers that single prefix and nothing else in the mill's bucket, so the administrator scopes both S3 actions to it.